**Q: I run a small shop and I'm constantly losing track of things. Honestly, is Claude Duet meant for someone like me, or who did Anthropic have in mind?**

Small business owners are one of the two groups Anthropic names. The company says it built Claude Duet, an app where Claude works as a proactive agent, for professionals and small business owners with more on their plates than they can track. Anthropic expects professionals who juggle many decisions a day to find it most useful. According to Anthropic, Claude Duet helps these users prioritize where to spend their time and energy, and it helps them leave room for ambitious projects that previously felt impossible or daunting.